# Review: the reminder prompt in a dental booking app

**Under review:** the prompt that the app sends to Claude through Claude Platform. It consists of "Write a reminder for this appointment." plus the patient, date, time, and treatment.

**Comment 1: the context is missing.** The app texts Claude's reply to the patient with no human check, and the prompt doesn't say so. Context tells Claude what the reply is for, where it goes, and who reads it. Is this a text or an email? Who is it from? Does anyone look at it first?

**Comment 2: two facts are absent.** The recorded reply included `[phone number]` and `[Practice Name]` because neither was supplied. The patient would receive those brackets unfilled.

**Comment 3: there are no constraints.** Constraints say what a reply must stick to or leave out. Without them, the recorded reply named "Root canal (second visit)", which others can see on a locked phone, and gave tips about the visit that should come from the dentist.

**Suggested additions** (the practice name and number are made up for illustration):

```
This reminder is sent as a text message from Maple Street Dental
(555-0142) the day before the visit. Nobody checks it before it goes
out, and other people can see it on the patient's locked phone.

Write a short message in plain text. Don't use Markdown, because a
phone shows asterisks and hyphens as plain characters.

Leave out the treatment. Don't give advice about the visit, since
advice should come from the dentist.
```

The first paragraph states context as facts. The second and third paragraphs, the output format and the constraints, are written as instructions, and a reason is attached wherever Claude couldn't have guessed the purpose.